**The Smartsheet connector for Claude: purpose and navigation**

Smartsheet has a connector listed in the Claude marketplace on claude.com under the description "Analyze and manage Smartsheet data with Claude." The connector supplies a set of named tools for working with Smartsheet, and the user directs the work through conversation. The listing gives two examples of what a user can ask for: an analysis of project timelines, and graphs that summarize the information in a sheet.

The listing also states the benefit it claims for users. It says that the connector "eliminates manual data entry and repetitive updates," so that people can focus on decisions while Claude handles the details. It describes the result as AI that understands a user's Smartsheet data and can act on it, so the claim covers action as well as analysis.

Work on Smartsheet data starts with finding it, and five of the connector's tools concern locating and organizing content. The `search` tool is the general means of looking something up. The other four deal with workspaces and folders:

- `list_workspaces` lists the workspaces.
- `browse_workspace` looks through a workspace.
- `browse_folder` looks through a folder.
- `create_workspace` makes a new workspace.

Of these five, `create_workspace` is the one that adds something new, while the rest find or display what already exists.